**Q: In Claude Managed Agents, does the whole agent have to freeze while a tool call runs or waits for my approval? I'd like to be able to message it in the meantime.**

Not with async tools turned on. With that feature, the agent keeps working and answers messages while its tool calls run. Approvals change too: a pending approval holds only its own call, so a tool waiting for your review doesn't block the rest of the agent's work. Turning async tools on is the recommended starting point when you draft an agent config, though there are cases for leaving them off. The tradeoff to account for is that async tools can add cost, and you can turn them off.